**Troubleshooting: missing access in a Claude Team or Enterprise account**

Access problems on these plans often come down to the member's role (User, Admin, Owner or Primary Owner) and to which plan the organization has.

**An Admin cannot view usage analytics.**
Check the plan. On Team plans, usage analytics are limited to Owners and the Primary Owner, so an Admin lacks access by design. On Enterprise plans, Admins can view them along with Owners and the Primary Owner. Users have no access on either plan.

**A member cannot enable an integration, a capability or public projects.**
Users and Admins do not have this permission. Ask an Owner or the Primary Owner, who are the only roles that can enable native integrations, custom integrations, capabilities and public projects.

**Prioritized Support routing is unavailable.**
Two conditions must both hold. The organization must be on the Enterprise plan, and the person must be an Owner or the Primary Owner. An Enterprise Admin does not qualify, and neither does an Owner on a Team plan.

**An Enterprise member lacks access that a typical User has.**
See whether the member is set to "Custom roles". Custom roles exist on Enterprise plans only and control feature access by group. A member with this setting receives no default permissions, so their access consists only of what the custom roles assigned to their groups provide. Review those groups and the custom roles attached to them.